**Decision Guide: Choosing a Fund Admin Skill by Timing**

The Fund Admin plugin for Claude ships with six skills, named `accrual-schedule`, `break-trace`, `gl-recon`, `nav-tieout`, `roll-forward` and `variance-commentary`. When the work falls is often a quick way to pick among them. Three common situations follow.

**A daily or month-end reconciliation is due.** Choose `gl-recon`. It takes a trade date or a period and reconciles the general ledger to the subledger. Matching happens at the position or transaction level. The skill surfaces breaks, which are items that do not agree, and assigns each break a classification by likely cause.

**Month-end close is under way and accruals need entries.** Choose `accrual-schedule`. The output is the period-end accrual schedule, in which each accrual has a computed entry, cited support and a drafted journal entry (JE). Plan for a review step, because the JE is not a posting. It is a draft that awaits controller approval.

**Statements are about to go to limited partners.** Choose `nav-tieout`, which is meant to be used before limited partner (LP) statements are distributed. It ties an LP statement to the fund's net asset value (NAV) pack. To do so, it recomputes the LP's capital account from the NAV components, and any line that doesn't agree is flagged.

In short, `gl-recon` serves both daily and month-end runs, `accrual-schedule` belongs to month-end close, and `nav-tieout` comes ahead of LP statement distribution.